Where should a setup tool look when a failure names no error code? A developer at a print shop chain hit this while activating a bucket for a job-ticket assistant.

For External Storage, the customer-owned storage of Enterprise Frontier Safeguards (in beta), the HTTP status explains an Admin API activate error that lacks `error.details.error_code`.

| Status | Meaning | Action |
| --- | --- | --- |
| 400, Amazon S3 | Anthropic refused the AWS account ID, bucket name or region | Follow the `message` |
| 400, Google Cloud Storage | Anthropic refused the region, project number or bucket name | Follow the `message` |
| 503 | Anthropic couldn't run its check | Retry in a few minutes |

For Amazon S3, the attach request can return that same 503. If it keeps happening, the developer tells the Anthropic account team.